Two different callers can present an outside token to the Anthropic API and produce the same kind of entry in the Claude Compliance API activity feed. A workload with a federated identity may offer an OIDC token in order to receive Anthropic API credentials, or an OAuth app may try to authenticate using a token from its identity provider. A review of either kind of attempt uses one activity type, `platform_federated_authentication`:

```
GET /v1/compliance/activities?activity_types[]=platform_federated_authentication
```